Zero data retention (ZDR) eligibility for strict tool use on the Claude API is listed as qualified. Prompts are not stored, and neither are Claude's outputs. The JSON schema alone is cached, and it stays cached for up to 24 hours since its last use. Restrictions apply to Covered Models. Strict tool use (`strict: true` on tools) makes tool inputs follow the schema that the developer supplies.